An Enterprise organization's export can miss Claude Science (beta) conversations held in Claude if it was built to collect nothing but sessions from the standalone Claude Science desktop app. The fix is to add the chat endpoints, which already serve every other chat in Claude and serve members' Claude Science chats in the same way. These endpoints belong to the Compliance API, which must be turned on for the Enterprise plan.